Before planning the next quarter, a product manager at a language school asks what travel features her team could build into its study-abroad portal with one Claude plugin. She wants a plain inventory.

The marketplace listing for Amadeus Travel Builder, made by Amadeus, shows six included components. Each one is for writing application code against the Amadeus Travel Builder APIs:

- `activity-search` covers tours and activities.
- `airline-code-lookup` resolves IATA or ICAO airline codes to airline names.
- `airport-city-search` supports a unified airport and city typeahead, a search box that suggests matches as someone types.
- `city-search` matches a typed keyword to cities.
- `flight-search` returns priced flight offers from multiple airlines.
- `nearest-airports` turns a latitude and longitude into airports within a radius.

She can map each planned portal feature to one of these six names when she briefs her developers.